Copying settings from a teammate's Claude Sonnet 4.6 project seemed like a shortcut for a developer building a label-printing helper for a plant nursery. His version uses Claude Haiku 4.5 to click through the printer's desktop program, and he brought over the value `computer-use-2025-11-24` unchanged.

That value belongs to other models. The computer use tool, which gives Claude screenshot, mouse and keyboard control, is in beta for Claude Haiku 4.5 and requires the beta header `computer-use-2025-01-24`. The matching tool version is `computer_20250124`, and the header must accompany every request.

In the TypeScript SDK he passes it through `betas` and uses the beta namespace:

```typescript
betas: ["computer-use-2025-01-24"]
```

The two header names look alike, so the date needs a careful check: `2025-01-24` is for Claude Haiku 4.5, while `2025-11-24` is for Claude Opus 4.7, Opus 4.6, Sonnet 4.6 and Opus 4.5.